**`Federation.Rules.Get`, `Update` and `Archive` (Anthropic Go SDK, beta)**

On `client.Beta.Organization.Federation.Rules`, the methods `Get`, `Update` and `Archive` target a single federation rule by its `federationRuleID`. Each takes a params struct as a third argument and returns `*anthropic.BetaFederationRule`. These beta methods of the Anthropic Go SDK map to GET (`Get`) and POST (`Update`) on /v1/organizations/federation_rules/{federation_rule_id}, and to POST (`Archive`) on /v1/organizations/federation_rules/{federation_rule_id}/archive.

```go
client.Beta.Organization.Federation.Rules.Get(ctx context.Context, federationRuleID string, query anthropic.BetaOrganizationFederationRuleGetParams) (*anthropic.BetaFederationRule, error)
client.Beta.Organization.Federation.Rules.Update(ctx context.Context, federationRuleID string, params anthropic.BetaOrganizationFederationRuleUpdateParams) (*anthropic.BetaFederationRule, error)
client.Beta.Organization.Federation.Rules.Archive(ctx context.Context, federationRuleID string, body anthropic.BetaOrganizationFederationRuleArchiveParams) (*anthropic.BetaFederationRule, error)
```